**A conversation about roles, overheard while planning a rollout**

Two engineers were mapping identity provider groups to roles on a self-hosted Claude Managed Agents server, which assigns `admin`, `developer`, or `user` from the groups in a caller's single sign-on token.

**Priya:** Our analysts build agents. I assume they need `developer`.

**Tomás:** The name suggests that, but `user` gives them identical access to resources. With either role, a caller sees and changes the agents, skills, sessions, vaults, and memory stores that they created, and nobody else's. Both can list and read environments and run sessions in them.

**Priya:** Then why have two roles?

**Tomás:** They diverge if the server forwards session metadata to other services, in request headers or agent tokens. A `developer` can set the forwarded keys to whatever they like. A `user` who sets one gets a `403` error.

**Priya:** We do forward metadata, and our internal routing service acts on it.

**Tomás:** So `developer` should go only to people we trust to pick those values. Everybody else, analysts included, gets `user`.

**Priya:** The platform team has to create environments.

**Tomás:** Creating, changing, and deleting environments, and creating their keys, takes `admin` or the server API key, the server's shared credential. Those two also see and change every resource.

**Priya:** Could we grant it with a pattern that covers all the platform groups?

**Tomás:** No, `admin` should map to exact group names. An administrator can start a session that uses any user's vault, which means we have to trust the group with every user's MCP tokens. I would name one group:

```yaml
roles:
  - group: cma-admins
    role: admin
```